How much of Anthropic's beta agent harness should live on your own infrastructure: the execution, or everything? If the goal is execution on infrastructure you control, as compliance or data-residency requirements can call for, the matching option is a self-hosted sandbox. If the goal is to operate the complete service yourself, the option is named self-hosted Claude Managed Agents. Both belong to Claude Managed Agents.